**Q: A friend's startup picks up the tab for some Claude calls and passes others to customers. Can any company on Linked billing do that?**

Most of it depends on one condition. Linked billing, in beta on the Claude API, lets the operator (the company running the app) decide on each request whether the linked customer pays or the operator does. Setting `bill_to` to `"user_profile"` in the `billing_policy` body field charges the customer, while `"self"`, or leaving `billing_policy` out, charges the operator. Any request that sends `billing_policy` needs the `user-profiles-billing-2026-10-01` beta header.

The exception is an organization that Anthropic has limited to billing customers. Such an organization has no choice and must bill the customer. The Claude API refuses its operator-paid requests with `linked_billing_required`.